Five components in the claude-quickstarts OpenShell policy reference for Claude Managed Agents serve the staging phase, Discover, when the goal is to learn what an agent needs: `grow`, `promote`, `shrink`, the breaker and the Claude reviewer. Nine others work in both Discover and the later Run phase, which holds agents to the agreed policy. They are the kill switch, the collector, the ledger, the hook, `check`, `verify-sandbox`, `prepare`, the prover client and the signed ceiling. The openshell-policy architecture calls that shared group the core.